Suppose a developer trimming the cost of a Claude app tries a new prompt, and its eval result is too close to the current best configuration to separate from measurement noise. The next variant does no better. That pair of back-to-back results is the signal to quit editing. An apparent edge counts only if it extends beyond the noise band, so two consecutive variants without such an edge over the incumbent trigger the prompt-round stopping rule of the cost-reduction search.